**Decision guide: does athletedata cover your devices and apps?**

The athletedata plugin in the Claude marketplace is meant, by its listing's account, to give Claude one place to read your training and act on it. Four checks show how that applies to a given setup.

**Is your app among those named?** The listing names Garmin, WHOOP, Oura, COROS, Polar, Suunto, Apple Health, Withings, Hevy, intervals.icu, TrainingPeaks, Wahoo, Zwift and MyFitnessPal. An app missing from those fourteen may still be connected, since the listing counts 30+ more.

**Do you want workouts on your wrist?** The listing names a shorter set for delivery: Garmin, COROS, Suunto or Apple Watch. After you ask for a session or a full training plan, it says, Claude builds structured workouts in your own zones and sends them to the watch, ready to start with one tap.

**Does your data live in Apple Health?** Seven of the plugin's tools carry that prefix. They are `apple_health_get_workouts`, `apple_health_get_run_stream`, `apple_health_get_vo2max`, `apple_health_get_sleep`, `apple_health_get_hrv`, `apple_health_get_resting_hr` and `apple_health_get_body_composition`.

**Is there a tool named for your service?** The tool list includes `garmin_get_activities`, `eight_sleep_get_sleep` and `apple_calendar_get_events`, along with three Concept2 tools: `concept2_get_result`, `concept2_get_results` and `concept2_get_strokes`. Two further tools, `delete_workout_from_watch` and `athletedata_subscription_status`, are listed as well.